Anthropic's Intune install and detection scripts deploy the Claude Desktop `.msix` package to Windows devices as a Win32 app. Their purpose is to keep Intune reporting the app as installed after Claude Desktop updates itself. Administrators preparing a fleet for Claude for Government can find them through `https://downloads.claude.ai/releases/enterprise/intune/Claude-Intune-README.md`.